Each year a commercial director watches contract talks with vendors absorb her team, from gathering background to typing final terms into the company's records. She wants to know how much of that cycle another retailer has managed to hand off. Anthropic's case study of Duvo, whose agents are built on Claude, reports on Rohlik Group's annual supplier negotiations. They were shortened by one month. Approximately 80% of the process was automated. That share runs from preparation, through contract generation, to ERP write-back, the step of recording the result in the enterprise resource planning system. The numbers apply to Rohlik Group specifically, and the 80% is given as an approximation.